**Pods in `Init` during an MCP tunnel certificate renewal**

Finding the pods in `Init` on a Helm install of a Claude Enterprise MCP tunnel changes the last renewal step: delete them so that they restart, and leave out the log check. In all other cases, allow up to 2 minutes after writing the new certificate and key, then inspect every install. The evidence you want is the line `TLS certificate reloaded` in the `mcp-proxy` log.